A food writer finds her recipe essays pasted onto another site. She never filed any paperwork with the government for them and asks her lawyer whether that rules out getting them removed.

According to the takedown skill in the ip-legal plugin of Anthropic's claude-for-legal repository, it does not. US copyright registration is not required to send a DMCA takedown notice. Registration matters later: the skill says it is required to file suit on a US work, and that whether registration came before the infringement controls statutory damages and fees. For that reason Step 1 of `/ip-legal:takedown --send` still asks for the US Copyright Office registration number and date, if any exist. Her lawyer can answer that there is none and continue through the remaining steps, knowing that a lawsuit on these US works would need registration first.